**Encryption in the Claude Science desktop app's local folder**

The Claude Science desktop app stores its data in a local folder on the computer running it, and encrypts only part of that data. Sign-in tokens are encrypted, and so are the credentials that members store for compute and cloud storage. Everything else in the folder relies on operating-system permissions, so an organization should apply its full-disk encryption and device management policies to the folder.